Finding ad creatives that resemble a winning one, filtering by visual tags, or searching by what an ad shows or says all draw on an indexed library of creative. In one Claude marketplace plugin for Facebook and Instagram advertising, that index takes in every image and video in the library, whether it was uploaded or is already running in the user's ad accounts. Extuitive describes this as the creative intelligence of its plugin, Lena.